Backend transfer state is the fix that the Zoom plugin's Video SDK web troubleshooting guide (anthropics/knowledge-work-plugins) recommends for a missed command channel transfer message. In a custom waiting room flow, the application keeps the state of the transfer from the waiting session to the main session on its backend, and it allows the customer to fetch the transfer details after joining. The transfer then no longer depends only on a command channel message, which the channel does not replay for a customer who joined late.